A count of a TRES Finance rollup rule's matches can still be obtained when the org's MCP schema has no `subTransactionRollupRulePreview` query, which `validate_query` or `introspect` will confirm. A single query carrying all of the rule's filters stands in for it, with `totalCount` as the only selection:

```graphql
subTransaction(... excludeRollups: true ...) { totalCount }
```

Because the incomplete period and buffer tail remain in this figure, it is slightly less precise; Claude states that caveat and retains the `~` prefix. The fallback is defined in tres-rollup-review, a skill in the TRES Finance plugin for Claude Code.